**`permissions.allow` and other keys that wait for folder trust**

`permissions.allow` rules in Claude Code's shared `.claude/settings.json` take effect for a teammate only once that person trusts the folder. The same wait covers `permissions.additionalDirectories`, `extraKnownMarketplaces`, and most `env` values. Before trusting, the teammate continues to get permission prompts and receives no plugins from a marketplace that the file declares. `deny` and `ask` rules behave differently: Claude Code applies them immediately, whether or not the folder has been trusted yet.